One agent currently does everything for a grant-writing service: finding funders, drafting the proposal and checking the numbers. The developer wants to divide the work among several agents and has opened a ticket called "find the opt-in flag for this". The service already runs on Claude Managed Agents, Anthropic's fully managed agent harness, which launched in beta on April 8, 2026.

The ticket can be closed quickly. Multiagent orchestration reached beta on May 6, 2026, and Outcomes reached beta the same day. Both came under the standard Managed Agents beta header:

```
managed-agents-2026-04-01
```

All Managed Agents endpoints already required that header, so the service's requests carry it today and need no additional one for either feature. For a team that reaches Claude through AWS, multiagent orchestration became available on Claude Platform on AWS on May 29, 2026.